**HIPAA and ZDR: matching results for MCP tunnels**

HIPAA is one of two data handling items recorded for MCP tunnels on Claude Platform, and its status is not eligible. The second item, zero data retention (ZDR), has the same status. MCP tunnels let Claude Managed Agents and the Messages API call private Model Context Protocol (MCP) servers running inside an organization's network, and they are in research preview on every model.